**I've just started looking after my company's Claude Enterprise account, and a colleague told me to try something called Analytics Chat. What is it, and why would I bother when the dashboards are already there?**

Analytics Chat is a feature of the Claude Enterprise plan for asking Claude about your organization's usage in plain language. It replaces two slower routes to the same information: clicking through dashboard tabs and exporting data. When you want to know something about spend or seats, for example, you put the question to Claude directly, and the answer comes back as a chart, table or stat card with a short written summary.